November 16, 2026, written 11.16.2026 in the version history, is the effective date of the first release of Anthropic's rules for organizations approved to offer constrained products or managed services through the Cyber Verification Program. The history's summary of changes for that release reads "Initial version." The release is numbered 1.0, and the rules are titled the Anthropic Cyber Defender Program Requirements.